**We signed up for EFS a while back, and now there's no HIPAA option anywhere in our Claude Console. Can sales just switch it on with a custom BAA?**

Not if your company confirmed that this organization doesn't process protected health information (PHI) in order to get Enterprise Frontier Safeguards (EFS). Anthropic records that confirmation, and the record blocks HIPAA readiness on both paths: self-serve in the Claude Console and a negotiated Business Associate Agreement (BAA). It also explains what you see, because the Console hides the **HIPAA compliance** card in this situation. Run your PHI workloads in a separate organization.